# Worked example: getting a workspace ready for EFS

Priya works on a platform that is preparing to offer Enterprise Frontier Safeguards (EFS) to its customers through Claude Platform. Her task is to get one workspace running with EFS on, Anthropic Human Review off, and a storage bucket attached.

**The Programs page.** In the Claude Console she opens **Programs** and sees no **Configure** control. That absence points to her access to EFS, so she checks it, and she continues once access is in place.

**First refusal.** She tries to turn on EFS in the Default Workspace, and Anthropic refuses. The Default Workspace accepts neither turning on EFS nor turning off Human Review, so she moves to another workspace.

**Second refusal.** The change is refused there too, this time because the Compliance API is off. Both enabling EFS and disabling Human Review depend on it. She turns on the Compliance API and tries again.

**Third refusal.** Next she attempts to attach the bucket by itself. Human Review is still on, and in that state Anthropic rejects attaching either a bucket or a key. She uses the Admin API and sends one request that sets both storage fields, which attaches the bucket and turns off Human Review at once.

**A colleague's missing control.** Her teammate Tomás can't find **EFS eligible** in the Console. Two things need checking: whether he has the Organization Admin role, and whether the organization accepted the EFS terms. The terms were accepted, but Tomás lacks the role, which accounts for the gap. Had both conditions been true, the team would have asked its Anthropic account team.